**Q: Which IAM action goes with which endpoint from the June 2026 additions to Claude Platform on AWS? I keep mixing them up.**

Two endpoints arrived a day apart, each with its own action.

On June 9, 2026, the Compliance API's Activity Feed became available at `GET /v1/compliance/activities`. The IAM action that authorizes it is `ListComplianceActivities`.

On June 10, 2026, `GET /v1/environments/{id}/work` followed. It lists the pending work for a self-hosted sandbox, and the authorizing action is `GetEnvironment`.

The second pairing is the easier one to get wrong. Although the endpoint returns a list of work, its action is named after the environment in the path.